Best Western, Choice, Hilton, Hyatt, Marriott and Radisson are the six brands named in the Claude marketplace listing of a hotel plugin that claims to cover all major hotel brands worldwide. Coverage is not limited to those brands, according to the same listing, which says the plugin also finds rates for independent and boutique hotels. The plugin making these claims is DirectBooker.